**My session in the Claude Desktop Code tab has gone on for hours. How can I tell how much of the context window it has used up?**

That depends on which Code tab layout you have. In the current layout, click the context meter under the prompt box to see what is filling the window, broken down by category. If the session details panel, the set of cards beside the chat, includes a **Context** card, open that card instead. In the earlier layout, click the usage ring next to the model picker, and its popover reports your context window usage.

One method works in both layouts. Type this in the prompt box:

```
/context
```

It prints a per-category breakdown of the session's context window in the chat.